A build engineer named Tomasz shares a Claude Code plugin with his team. On a colleague's fresh checkout the configuration has never been created, and the script stumbles on with confusing output instead of stopping with a clear message.

The settings parsing guide in the plugin-settings skill of the plugin-dev toolkit (anthropics/claude-plugins-official) shows two checks on the `.claude/plugin-name.local.md` file. The test `[[ ! -f "$FILE" ]]` catches a file that does not exist, and `[[ ! -r "$FILE" ]]` catches one that cannot be read. When either check fails, the script prints an error to stderr with `>&2` and stops with `exit 1`.

```bash
FILE=".claude/my-plugin.local.md"

if [[ ! -f "$FILE" ]]; then
  echo "Settings file not found" >&2
  exit 1
fi

if [[ ! -r "$FILE" ]]; then
  echo "Settings file not readable" >&2
  exit 1
fi
```